**Q: I want Claude Code to help me share a mod I built, but there might be an API key lying around in the folder. Does it check for that?**

It does. Claude Code 2.1.300 (October 14, 2026) improved mod sharing in the built-in `plugin-authoring` skill so that Claude scans a mod's files for keys before opening them. The scan happens first, ahead of reading the files. There is also a boundary on where it looks: if the folder is outside the project, Claude asks before scanning it. So when your mod lives somewhere other than the current project, expect a question from Claude before the scan begins.